**Code Review's All repositories setting after unlinking**

All repositories is a setting in Code Review for a linked GitHub organization. Claude Code 2.1.319 (November 6, 2026) changed unlinking so that it also turns this setting off for that organization. Relinking does not restore it. The setting stays off after the organization is linked again until someone turns it back on.